**Q: Half our stack is on AWS and the other half is on Microsoft. Could both teams get Claude Fable 5.1 when it came out?**

Both could. When Claude Fable 5.1 (`claude-fable-5-1`) launched on September 1, 2026, it was available in five places:

- the Claude API
- Claude in Amazon Bedrock
- Claude Platform on AWS
- Claude Models on Google Cloud (Google managed)
- Claude in Microsoft Foundry

Your AWS team therefore had two routes at launch, Claude in Amazon Bedrock and Claude Platform on AWS, and your Microsoft team had Claude in Microsoft Foundry. Either group could also call the model directly through the Claude API.